An owner reading a finished profile sees a block headed "Best customers look like", which covers industry or trade, size band, geography, the channel those customers are usually found through and their typical first purchase. A second block, headed "Worst customers look like", holds the counter-pattern when one is clear. This two-part layout is how the lead-finder skill, in Anthropic's Small Business plugin, presents its Ideal Customer Profile.